A manufacturer's backfill job for Claude for Microsoft 365 conversations pauses on Friday and saves its place. On Monday it resumes from the bookmark and receives 400 Bad Request.

The bookmark is a page cursor, the `next_page` value from the Compliance API's local session messages endpoint, `/v1/compliance/apps/sessions/local/{session_id}/messages`, available to Claude Enterprise organizations. One pass through a transcript is a walk, and its cursors expire 24 hours after the walk's first page. The 400 tells the caller to restart without `page`. The restarted walk reflects the current retention boundary, so messages that aged out in the meantime are not returned.

Cursors are also bound to their session and sort order. Using one with another session or a different `order` returns 400 as an invalid cursor. The job should store each cursor with its session ID, `order`, and first-page time, and discard it once 24 hours have passed.